**Registry value types in Claude Desktop's Windows policy**

`REG_QWORD`, `REG_MULTI_SZ`, and `REG_BINARY` are registry types that Claude Desktop on Windows warns about: the app's log and `managed-config.txt` in the diagnostic report flag each configuration key written as one of them. Policy values have to use the types that the app reads. `REG_EXPAND_SZ` should be avoided as well, since a single value of that type under `HKLM` disables user policy without supplying any configuration.